Setting `default_config` to `{"enabled": false}` on an `mcp_toolset` entry puts the Claude API's MCP connector (beta `mcp-client-2025-11-20`) in allowlist mode for that remote MCP server: disabled becomes the default for all of its tools. A companion field, `configs`, holds overrides for individual tools, keyed by tool name. Neither field is required on the toolset.

```json
{
  "type": "mcp_toolset",
  "mcp_server_name": "example-mcp",
  "default_config": {"enabled": false}
}
```